A marketing analyst has written long paragraphs explaining how to pull campaign results, yet coworkers still message him because they cannot turn the prose into working SQL. Three tips for domain files in the data-context-extractor skill of Anthropic's Data Analyst plugin apply. A domain file is a reference for one area of data, here marketing. One tip puts real query examples ahead of abstract descriptions, summed up as "Show don't tell". Another says to keep sample queries runnable by using real table and column names. A third says to note nested/struct fields explicitly because "These trip people up". He replaces his paragraphs with actual queries and lists each nested field in the template's form:

```markdown
- `[struct_name].[field_1]`: [DESCRIPTION]
```